**Reference card: rules for a `predefined_agents` list**

A predefined agent in Claude Managed Agents (beta) is a saved agent that another agent names in its `multiagent` block. With the `multiagent_20261001` type, which Amazon Bedrock doesn't offer, there are two places to name one: `subagents.predefined_agents` for direct delegation and `workflows.predefined_agents` for dynamic workflows, the background programs that run many agents. Four rules cover both.

| Rule | What it says |
| --- | --- |
| Size | A list holds up to 20 unique agents, and each list has its own 20. |
| Depth | A listed agent can't have `multiagent` set. |
| Geography | Every agent involved pins the same inference geography, or none pins one. |
| Version | A listed agent stays at the version resolved when the listing agent was created or updated. |

**Size.** The number counts distinct agents. The listing agent can call several copies of one subagent, bounded by the session's thread limit.

**Depth.** Delegation goes down one level. A create or update request that references an agent with its own `multiagent` setting fails with a 400 validation error.

**Geography.** The pin is `inference_geo`, inside the `model` of an agent definition. The comparison includes the listing agent and the members of both lists, and a mismatch in either list returns a 400 validation error. The check happens when the agent is saved and again when an override at session creation changes any pin.

**Version.** Creating or updating the listing agent takes a snapshot of its configuration. Edits made afterward to a listed agent's definition aren't picked up, and an update that omits the list leaves the pinned versions as they are.